At a data consultancy, Hannah's Claude Code cloud sessions already run on company servers. Each session, though, needs a particular language toolchain ready and a short-lived credential tied to the person who started it. So far she has prepared these by hand before anyone begins.

A wrapper script solves this in Claude Code self-hosted environments (public beta on Team and Enterprise plans). The runner, the process that executes sessions on her servers, starts the wrapper in place of the Claude Code binary. Wrappers are meant for per-session setup that the runner can't do on its own:

- provisioning short-lived credentials scoped to the session creator
- exporting environment-specific secrets
- preparing language toolchains
- applying resource limits around the child process

Hannah's two chores match the first and third items. She writes them into one executable file, ends it with `exec "$CLAUDE_RUNNER_CLAUDE_BIN" "$@"`, and points the runner's `--exec-path` flag at it.